Sending `model-context-window-exceeded-2025-08-26` as a beta header replaces a rejection with a stop reason on Claude models that predate Claude 4.5. Without the header, those models return a validation error whenever input tokens plus `max_tokens` exceed the context window. With it, the Claude API accepts the request and, should generation reach the window limit, stops with `stop_reason: "model_context_window_exceeded"`. An input that is too large by itself still fails with a 400 `invalid_request_error` ("prompt is too long") on every model.